A planning sheet for a data-cleaning agent ranks candidate setups from cheapest to dearest purely by Claude model tier, and the developer intends to test them in that order. Tier order cannot be trusted to give cost order, because the measured cost bands of adjacent tiers overlap.

One measured program shows this. Across two draws, the top tier at low effort had a per-run cost of about 0.8× and about 1.5× that of the mid tier at medium effort, landing once below it and once above it, and it solved more cases in both draws. The mid-tier figure was itself a single draw, so the numbers show overlap, not a fixed ratio. The developer should measure per-run cost for each model and effort pairing on the agent's own eval instead of assuming it from the tier.